To send a prompt to Claude Code from TypeScript and handle each message as it arrives, iterate over an async generator with `for await`. The prompt can be a plain string or an async iterable of `SDKUserMessage` values, and the `options` object of type `Options` may be left out. The TypeScript Agent SDK function that creates this generator and returns it as a `Query` is its primary one, `query()`:

```typescript
import { query } from "@anthropic-ai/claude-agent-sdk";

for await (const message of query({ prompt: "Hello" })) {
  console.log(message);
}
```